**I uploaded a file early in a long Claude Code session. My understanding is that it gets attached again automatically after the conversation is compacted. Correct?**

That stopped being true in Claude Code 2.1.333. The release changed compaction, the step that `/compact` runs on a conversation, so that three kinds of material are no longer re-attached afterwards: uploaded files, downloads and saved tool results. They aren't out of reach, though. According to the changelog, Claude can read them again when it needs them. Your upload will not come back into the conversation on its own after compaction, but it can be reread if the later work calls for it.